Priya, a research engineer at a robotics lab, wants a Python assistant that searches a collection of AI papers before it answers. She copied a typical ReAct agent template from an old LangChain project, swapped in Claude, and now wonders whether that agent style is the right starting point.

The Claude Cookbook tutorial "Claude RAG agents with LangChain v1" (published March 14, 2024, pinned to `langchain` 0.1.11 and `langchain-anthropic` 0.1.4) chooses a different type: the LangChain XML agent. RAG means the agent retrieves knowledge to answer with. The tutorial says the XML agent is built primarily to support Anthropic models, and that the format typical ReAct agents produce is not as well supported by them. Its code uses `claude-opus-5-5`. On those versions, Priya should build an XML agent from a prompt, an LLM and a list of tools, with tool calls written like this:

```
<tool>{tool name}</tool>
<tool_input>{tool input}</tool_input>
```